**Q: Our chart of accounts has one account called "Inventory Asset" and nothing per coin. My understanding is that the TRES ERP rule skill should raise that with me instead of mapping every asset to it. Correct?**

Correct, when the organization is in by_asset cost basis mode, where inventory is tracked by asset class. The tres-erp-rule-suggestions skill in the TRES Finance plugin tells Claude what to do if the chart of accounts (CoA) has only a generic inventory account, such as "Inventory Asset", and no per-asset accounts. Claude should flag the situation to the user and recommend creating per-asset inventory accounts for the significant assets. The skill's wording on the alternative is explicit: "Do NOT silently map everything to a single catch-all."